Metadata about filter conditions and metadata about response fields each have a dedicated tool among those that connect Claude to Chargebee billing data. The response field tool is `data_lookup-get_response_field_metadata_tool`, and the filter conditions tool is `data_lookup-get_filter_conditions_metadata_tool`. These are the only two tools with the `data_lookup` prefix that the Chargebee plugin lists in the Claude marketplace.